**Q: Every Friday, Claude files the same expense report in a desktop app through the computer use tool, and it trips over the same quirks each week. What belongs in the prompt, and what belongs in the system prompt?**

Write the task prompt as a well-defined job with an explicit instruction for each step: open the app, choose the report template, fill each field, submit. Because this workflow repeats, also include example screenshots and tool calls from a run that succeeded, so that Claude has a working pattern to follow.

Use the system prompt for knowledge you have ahead of time. When you know which tasks are coming, or you keep hitting the same clear set of issues, put explicit tips or instructions for them there. A quirk that you see every Friday is a good candidate.